The first-party Claude API and the cloud platform APIs differ in who bills the customer and in how features arrive. With the first-party API, billing and support come from Anthropic, and developers have direct access to the latest models and features. Cloud platform APIs on AWS, Google Cloud, and Microsoft Azure are integrated with the cloud provider's billing and IAM. Feature availability and timing vary by platform, so each platform's page should be checked for a needed feature.